# Reviewer's Checklist for an Unattended Morning Plant Pulse

Nobody watches an unattended run of `morning-plant-pulse`, the overnight report skill in Anthropic's Claude for Manufacturing plugin. A supervisor can test the resulting Operations Command Center dashboard against the skill's own rules.

**Counts**
- The structured dataset accompanies the page and includes the figures block, the listing of computed figures that the page quotes.
- Each count on the page was printed from a computation and appears with its filter.
- Each trend point is listed with the records it came from.
- The problem count equals the number of problems listed under it. A mismatch is the defect the skill says to look for.

**Order of the Today panel**
- The `safety:` lines and any safety-flagged diagnosis record come first, followed by the freshness banner, which must not be a footnote.
- Today's actions come next. Each states the issue, impact, next step and owner role, and is marked as a decision, an investigation or an observation.
- Output against plan follows, then OEE (overall equipment effectiveness) with three separate components, downtime ranked both ways, and priced losses.
- Every significant exception carries a traced reschedule move.
- The panel ends with "Blocked — safety status unknown," the numbered data-problems table with its count, and "Checked, nothing wrong," whose items are not in that count.

**Coverage**
- Where reason codes are heavily "Other", the report raises that coverage problem as its own finding and does not smooth it over.

**Duplicates**
- After a re-run, the day still has one record and the site still has one page, since a re-run overwrites the record and updates the same dashboard.
- A day first stored as `data_complete: false` holds the complete record once a late export has landed and the day has been re-run.
- If the dashboard was renamed, the title lookup could not find it, so a new one exists and the run said so.